**Got an hour left on an audit of the eval behind our Claude-powered search feature. What sorts of findings are quick enough to just fix?**

Several common ones need only a small change. You can add a `status` field, pin a seed, normalise values before comparing them, or randomise A/B. Re-drawing the train/test split is in the same category. When a finding comes down to an edit of that size, offer the fix and make it instead of only flagging the problem. Still describe what you observed and why it might matter, with a pointer to the file, function, case ID or transcript line, since the eval's author often knows of a constraint, deadline or deliberate trade-off that you don't.